Lucía, a product lead at a meal delivery company, has a draft of changes to her Voiceflow agent. She would like Claude's help seeing how the draft differs from what customers use now, but she worries that something will go live before she has approved it.

The `voiceflow-environments` skill in the Voiceflow plugin for Claude addresses both concerns. It resolves Voiceflow environment aliases and drafts, clones environments and compares changes, which covers the review that she wants.

For the steps that worry her, the skill sets a condition. In the words of the plugin's listing on claude.com, it directs Claude to "merge or publish only after the user confirms each action." The confirmation applies to each action, so a merge calls for Lucía's confirmation and a publish calls for another. She can ask for the comparison first, read it, and then decide whether to confirm.